**Q: I manage our Claude organization. Where is the switch for Claude Sheets, and can I limit it to the finance group?**

On Team and Enterprise plans, Owners and Primary Owners turn Claude Sheets, the beta spreadsheet built into Claude, on or off in Organization settings > Artifacts, under Templates. Artifacts must also be on for your organization. Claude Sheets is on by default on Team plans and off by default on Enterprise plans. An admin on either plan can also turn off Sheets in Organization settings > Capabilities.

On Enterprise plans, you can restrict it to a group like finance: once Claude Sheets is on, custom roles can limit it to specific groups.